**Default scope of `claude mcp add`**

`claude mcp add`, the Claude Code command for registering an MCP server, saves the entry to local config for the current project folder by default. Claude Code then sees that server only when it is run from the same folder. For example, after running the commands below, later `claude` commands that need the `quickstart` server should also be run from `mcp-quickstart`:

```bash
cd mcp-quickstart
claude mcp add --transport http quickstart http://localhost:3000/mcp
claude mcp list
```